Claude Opus 5 bills five kinds of tokens, each priced per million tokens (MTok):

| Token type | Price |
| :---- | :---- |
| Input | $5 |
| Output | $25 |
| Cache write, 5-minute | $6.25 |
| Cache write, 1-hour | $10 |
| Cache read | $0.50 |

The three cache rows apply to prompt caching. Requests sent through the Batch API receive a 50% discount on input and output. These figures belong to this legacy model; the cache read rate, in particular, differs on other Claude models.